A comic book price tracker already has one Claude agent working in managed sessions. Its developer now wants that agent to spin up many helpers for a bulk regrading of listings, and she has spent ten minutes guessing what extra opt-in string the new ability might need.

There is no second string to find. The ability is dynamic workflows, which lets a Claude Managed Agents agent write a workflow (a program that runs many agents and combines what they return) and start runs of it. It is in beta on every model, and the one beta header listed as required is the Managed Agents header:

```
managed-agents-2026-04-01
```

No separate workflow-specific header is listed. The on/off switch lives in the agent instead: the `workflows` setting in its `multiagent` block, spelled `Workflows` and `Multiagent` in the C# and Go SDKs.